A cascading skill delete in the public API removes a skill and its versions in one request. The Claude Compliance API's activity feed (`GET /v1/compliance/activities`) captures that as one combined entry rather than a separate version-deleted activity for every version, and the entry can be checked against the version-created records logged earlier. That entry is the `claude_skill_deleted` activity, and the field set for this kind of deletion is `versions_deleted`. For a skill that works as a plugin, `claude_plugin_deleted` is recorded instead.